# Missed scheduled times in Claude Desktop on 3P

Suppose a laptop sleeps through three daily runs of a scheduled task in Claude Desktop on third-party (3P). When it wakes with the app open, or when the app next opens, the user gets one catch-up run, for the latest of the three times. A single missed time likewise produces one late run. A recurring task ignores any missed time more than seven days in the past and doesn't list it. The two earlier misses in this example show in the task's **History** as one entry marked **Skipped**.